The Oak National Academy connector for Claude, whose content covers Key Stages 1 to 4 of England's national curriculum, includes five key stage tools and four programme tools. Both groups have a base tool plus variants named for assets, questions and units, and the key stage group has a further variant named for lessons.

```
get-key-stages
get-key-stages-subject-assets
get-key-stages-subject-lessons
get-key-stages-subject-questions
get-key-stages-subject-units
get-programmes
get-programmes-assets
get-programmes-questions
get-programmes-units
```